At two in the morning an on-call technician is staring at a dashboard full of warnings, trying to work out which one started the trouble. Later he asks whether coding assistants are ever used for keeping systems running, as opposed to writing new features.

At JPMorganChase they were, according to Anthropic's article of November 9, 2026. The article said the firm's infrastructure and operations teams used Claude Code for three jobs: monitoring, alerting and root cause analysis. Monitoring means watching systems, alerting means raising a signal when something goes wrong, and root cause analysis means tracing a failure back to its origin. Anthropic described this operations work as part of a wider rollout in which JPMorganChase was bringing Claude to more employees across the firm.